**My Bedrock chat history with Claude keeps filling up with blank messages. After every reply I run my tool handler and append whatever it returns. What am I doing wrong?**

The trouble is the word "every". When Claude on Amazon Bedrock gets a simple question such as "What is 1+1?", it needs no tool and answers directly. That response holds no tool request, so your handler has nothing to run. Appending its output anyway puts an empty message into the conversation history.

Make the tool step conditional. Each Claude response carries a stop reason, which explains why generation ended and is available in Python as `response["stopReason"]`. Run tools and append their results only when the value is `"tool_use"`. With any other value, skip the tool handling so that nothing empty gets added.